**Archived** status carries over when you move Claude Desktop data in a zip file under Claude for Government. Cowork tasks and Code sessions that you archived on the old computer arrive archived, so they're missing from the sidebar. To see Cowork tasks, go to where they're listed, hover over **Recents** in the sidebar, click the filter icon **Filter and group recents**, and select **Status > Archived**. To see Code sessions, open the **Code** tab, hover over the heading above the session list, click the **Group and sort** icon, then **View all**, then **Archived**.